An engineering manager has been asked to build a sales assistant and fears that her small team will spend months on servers and session plumbing before touching anything about selling. Anthropic avoided that work by using Claude Managed Agents (beta), according to Carl Johnson's article of September 30, 2026. Anthropic's buying agent is simple under the hood: a prompt, a handful of tools, and Claude. The platform takes care of hosting, session management, tool orchestration and the agent loop. Because of that, Johnson wrote, Anthropic's engineers spent their time with sales designing the buying experience instead of building infrastructure. The team's effort went into the three things that are specific to selling: the prompt, the tools and the knowledge base.